**Background tasks pane in Claude Desktop**

The **Background tasks** pane shows the background work running inside the current session of the Claude Desktop Code tab: subagents, background shell commands, and dynamic workflows. You can open it once the session has background work. Click an entry to view its output in the subagent pane or to stop it. For activity in other sessions, use the sidebar or ask Claude to check on them.